A developer maintaining her team's fork of a coding agent wants to stop patching model-access permissions by hand and needs the exact statement to commit.

LEARNINGS.md in Anthropic's archived riv2025-long-horizon-coding-agent-demo proposes one for `infrastructure/lib/claude-code-stack.ts`, the CDK file that defines the AWS stack. It is needed because the generated `AgentCoreBedrockInvokePolicy` uses `anthropic.*`, which misses cross-region inference profiles named `us.anthropic.*`.

```typescript
new iam.PolicyStatement({
  effect: iam.Effect.ALLOW,
  actions: ['bedrock:InvokeModel', 'bedrock:InvokeModelWithResponseStream'],
  resources: [
    `arn:aws:bedrock:*::foundation-model/us.anthropic.*`,
    `arn:aws:bedrock:*::foundation-model/anthropic.*`,
    `arn:aws:bedrock:*:${this.account}:inference-profile/*`,
    `arn:aws:bedrock:*::foundation-model/*`,
  ],
})
```

The statement allows two actions, `bedrock:InvokeModel` and `bedrock:InvokeModelWithResponseStream`, on four resource patterns: three for foundation models and one for inference profiles in the deploying account. The README also tells adapters to review the IAM policies against their own threat model before deploying to an account that holds real workloads or data.